An associate at a small firm plans to paste a rule citation from her regulatory digest straight into a client email. The footer of that digest, produced by the reg-feed-watcher skill in the regulatory-legal plugin of Anthropic's claude-for-legal repository, opens with "Verify citations before relying on them."

It explains that the regulatory citations were AI-generated, have not been checked against a primary source, and that such citations are sometimes fabricated, misquoted or stale. Before acting on any rule, guidance or enforcement action, she is told to confirm its accuracy, effective date and current status against Westlaw, her firm's research platform or the issuing authority's website.

Tags on each item, such as `[Federal Register]` or `[web search — verify]`, show where the citation came from. Those with `verify` carry higher fabrication risk, so she checks them first.